A timeout, a capacity limit and a rate limit are three different ways for the advisor model's server-side run to fail in the Claude API's beta advisor tool, and each has its own code. When the advisor sub-inference runs out of time, the `advisor_tool_result_error` carries `execution_time_exceeded`. When it is rate-limited, the code is `too_many_requests`. Hitting capacity limits produces `overloaded`. In every case the executor model, which made the call, receives the error and continues without further advice.